A junior developer is scripting a report that prints the line of code where each Sentry error happened, and her first draft keeps showing the outermost call instead. According to the Sentry API reference in the sentry-api skill of Anthropic's claude-tag-plugins repository, an event's `entries[]` is a list of typed parts, and the one for exceptions looks like this:

```json
{"type": "exception", "data": {"values": [
  {"type": "ValueError", "value": "...", "module": "...",
   "stacktrace": {"frames": [{"filename","function","lineNo","colNo","context","vars","inApp"}, ...]}}
]}}
```

Each item in `data.values[]` carries `type`, `value`, `module` and `stacktrace.frames`. The frames run from outermost to innermost, so the first frame is the outer call and the crash site is the last one, `frames[-1]`. She should find the entry whose `type` is `exception` and read `filename`, `function` and `lineNo` from that final frame.